**Declaring the wait tool alone is enough**

Even a first request with no tool calls in its history can be rejected with `does not support async tools` if its model lacks that support. The reason is how the Claude Messages API classifies requests. Having the wait tool qualifies by itself, just as a running result (`status: "running"`) or a late result (a further result for the same call) does. Any of the three means that the request uses async tools.